Devon, a contractor, has just joined a client's organization. A Claude Code skill that ran its formatting script after each edit at his last job now does its work with no script running, and `/hooks` shows none of the skill's hooks. He wonders whether company policy is behind it.

He can find a clue by typing `/status` in a Claude Code session and reading the `Setting sources` line. If that line includes `Enterprise managed settings`, a plugin-only lock is possible. That lock comes from the `strictPluginOnlyCustomization` managed setting, which restricts hooks (handlers that run automatically during a session) to plugins and managed settings. Under it, only plugin skills, bundled skills and skills in the managed settings directory keep their frontmatter hooks.

The status line alone doesn't confirm the lock, so Devon's next move is to ask the administrator whether `strictPluginOnlyCustomization` locks hooks.